Claude 3D Builds has current limitations on design size and interface language. Large designs can be slow or can fail to open, especially on phones. Buttons and menus are in English, but people can chat with Claude in other languages. 3D Builds is the artifact type for designing physical objects, offered in beta on Pro, Max, and Ultra plans.